**Q: I'm about to poke at the code in anthropics/claude-code-security-review and want to be sure I don't break anything. It uses pytest, right?**

Yes. The repository for the Claude Code Security Reviewer GitHub Action validates its functionality with a test suite that is run through pytest. Change into the repository directory and point pytest at the `claudecode` directory:

```bash
cd claude-code-security-review
# Run all tests
pytest claudecode -v
```

The command `pytest claudecode -v` runs all tests. The test suites are the `test_*.py` files in `claudecode/`, which sit alongside source files such as `github_action_audit.py`, `prompts.py` and `findings_filter.py`.